**Why does the employment-legal plugin make such a fuss when a non-lawyer wants to answer a demand letter? It's just a reply.**

The internal-investigation skill in Anthropic's claude-for-legal employment-legal plugin warns non-lawyers that responding to a demand, charge or complaint has legal consequences, and it names three. Positions taken in the response are admissions in later proceedings. Defenses can be waived inadvertently. Privilege over the underlying investigation can be lost.

The skill adds its own view of the risk: "Agency and demand-letter responses are a place where untrained replies regularly create more exposure than the underlying allegation did." Alongside the warning, it asks whether an attorney has reviewed the response and bars an external-response draft without an explicit yes.